**Will a tool class called `MyJSONParser` turn into `my_j_s_o_n_parser`?**

*A naive snake-case converter puts an underscore before every capital, and I assume the Anthropic Java SDK does too.*

It doesn't; you get `my_json_parser`. When the SDK derives the tool name that Claude uses from your class's simple name, it lowercases every letter and puts an underscore before an uppercase letter in only two situations:

- The previous character is a lowercase letter. `ParseJSON` becomes `parse_json`, because the `J` follows `e`.
- The previous character is uppercase and the next one is lowercase. In `MyJSONParser`, the `P` sits between `N` and `a`, so a new word starts there.

Capitals inside an acronym, such as the `S`, `O` and `N`, meet neither condition and stay joined. Every other case, including a capital after a digit, gets no underscore. `@JsonTypeName` on the class sets a different name.